**The same 40 lines pasted into every conversation**

A developer at a podcast network uses Claude to write show notes. Every new conversation starts with the same long block about timestamp style, guest bios and sponsor wording. When someone forgets the block, the notes come out in the wrong shape.

The pasted block is a prompt: a conversation-level instruction suited to a one-off task. Show notes are a recurring job, so Agent Skills are the better fit. A Skill is a directory of instructions and optional resources that Claude loads on demand, so the same guidance doesn't have to be repeated across conversations.

The developer moves the block into the body of a `SKILL.md` file and writes a `description` saying that the Skill formats show notes and applies when they are requested. Claude reads the instructions when a request matches that description. A single unusual request can still go in a prompt.